"Our caching isn't working" and "I think our code changes earlier turns" lead to the same inspection of a Claude API loop. Follow what happens from one call to the next and note any step that reorders, trims or edits prior messages, the `system` parameter or the `tools` parameter. Also establish whether the requests set a cache breakpoint. Those two checks make up the prompt caching diagnosis in the `/claude-api latency-optimize` workflow.